The React Native Video Sessions use case of the Zoom plugin, a partner-built Claude plugin in Anthropic's knowledge-work-plugins repository, lists three conditions under "When to Use". The first is that the developer needs a fully custom user experience and not the Zoom Meeting UI. The second is that the work is an iOS/Android app built with the `@zoom/react-native-videosdk` package. The third is a need for helper-based features, with chat, share, recording and transcription given as examples.